**Controlling what happens to invalid thinking blocks**

*Want CI to fail loudly when a Claude Fable 5.1 history gets mutated. Is there a switch? And an opposite one?*

Yes, one setting covers both: `thinking.block_binding.prefix_mismatch_behavior`. It decides the fate of a thinking block that fails the Claude API's prefix check, meaning the system prompt, tool list or an earlier message changed ahead of it.

| Value | Result |
|---|---|
| `"error"` | The API rejects the request with a 400 error. |
| `"drop_block"` | The API drops the invalid blocks. |

For CI, pick `"error"`. The setting is in beta, so whichever value you choose, send the beta header `thinking-binding-controls-2026-08-01` with the request.